A support team keeps an issue tracker and a repository of runbooks, and it wants Claude to use both from Slack. In Claude Tag, that access is collected under one name, for example Support tools, optionally with instructions such as "Check the support runbooks before you answer a customer question." The named set, which may include connectors, repositories, plugins, credentials and domains, is called a Bundle. Once it is attached to the team's Slack channel or workspace, Claude can work with those tools in that place. The Claude Tag API for Bundles is a beta limited to Claude Enterprise organizations.